**Diagnosing a 401 from the gateway in the Claude Office add-in setup**

A 401 during the setup's smoke test, with "no Authorization header" in the gateway's logs, shows that the gateway wants `Authorization: Bearer <token>`. Custom and enterprise gateways commonly expect that scheme, while the Claude Office add-in's default is `x-api-key: <token>`, the form that works with LiteLLM, Portkey and Kong without changes. Trying the default first is the advised way to find out when the scheme is unknown. To switch to the bearer form, the admin sets `gateway_auth_header=authorization`.